**`MCP::Tool` in the Ruby MCP SDK**

`MCP::Tool` is the base class for tools in the Ruby Model Context Protocol (MCP) SDK, the `mcp` gem. Every tool is its own class that subclasses it, describes itself with class-level declarations, and puts its logic in a class method named `call`. A shortened weather alerts tool shows the shape:

```ruby
class GetAlerts < MCP::Tool
  tool_name "get_alerts"
  description "Get weather alerts for a US state."

  class << self
    def call(state:, server_context: nil)
      # tool logic
    end
  end
end
```